At a small software startup, Lucía maintains the deployment pipeline. Her company uses a Claude Console organization, and she wants the pipeline to read the list of network ranges the organization permits. The only key she has is a service account key tied to one workspace.

That key does not qualify. In a Claude Console organization, the beta endpoint `GET /v1/organizations/ip_allowlist` accepts three kinds of credential. The first is an Admin API key. The second is an OAuth access token with the `org:admin` scope. The third is a personal key or service account key that meets two conditions together: it isn't scoped to a workspace, and its linked account has the admin role. Lucía can use an Admin API key, or a service account key without workspace scoping whose account is an admin. Her requests also need the header `anthropic-beta: admin-ip-allowlist-2026-10-22`.